Matching a reported violation back to its original comment takes only a list lookup when moderating content in batches with the Claude API. The prompt labels every message with its index, and the requested JSON reply refers to flagged messages by that same position. With the comments in a Python list `user_comments` and the parsed reply in `response_obj`, the text is recovered like this:

```python
for violation in response_obj["violations"]:
    print(user_comments[violation["id"]])
```

The field that carries the position in each violation entry is `id`.